The Lock Screen shortcut for Claude for iOS lets a user open the app from the Lock Screen on iOS 18 and above. Setup takes six steps:

1. Tap and hold the Lock Screen to open Customize Wallpaper.
2. Tap "Customize."
3. Choose "Lock Screen."
4. Click an empty area on either of the two bottom circular slots.
5. Scroll to add "Open Claude."
6. Click "Done" in the top right corner.